**Q: My plan is to import most things from `@anthropic-ai/claude-agent-sdk/core` and pull just `InMemorySessionStore` from the package root. They're the same library underneath, so mixing is fine, isn't it?**

Don't mix them. In the TypeScript Agent SDK, the root entry (`@anthropic-ai/claude-agent-sdk`) and the `/core` entry are separate bundles. A process that loads both gets two copies of the SDK's classes and two copies of its state.

Pick one entry per process. Since `/core` excludes the `InMemorySessionStore` class, as it does the `getSessionMessages()` function, a process that needs it should import everything from the root. Choose `/core` when your application bundles the SDK with its own dependencies and needs none of the excluded exports; it requires Agent SDK v0.3.282 or later.